The `anthropic-beta` header on a Claude API request causes a 400 `invalid_request_error` when its value does not exist or is not enabled for the organization. Both cases return this message:

```
Unexpected value(s) `<value>` for the `anthropic-beta` header.
```

Since the text is identical, the message does not reveal which of the two causes applies.